# Troubleshooting: A Claude Code Eval Suite That Misses Problems

**Symptom.** Your CI eval suite for Claude Code keeps passing, and you doubt that it would notice a harmful change to the agent's configuration. An eval here means a prompt plus checks, run non-interactively to regression-test CLAUDE.md, skills, and hooks.

**Cause 1: the run uses `--bare`.** Look at the `claude -p` command in the workflow. Claude Code's `--bare` flag shortens startup for non-interactive runs by not loading CLAUDE.md, skills, or hooks, so the files under test never reach the agent. Take the flag out. The example in Claude Academy's AI-native SDLC playbook runs without it, where `$eval` is the eval's JSON file:

```bash
claude -p "$(jq -r '.prompt' $eval)" \
  --allowedTools "Read,Edit,Bash(make test)" \
  --output-format json > /tmp/result.json
```

**Cause 2: the cases have aged.** Models improve, and a case that used to discriminate can stop doing so. Treat the suite as live and add new cases that arise from ongoing monitoring.

**Cause 3: one check covers less than it appears to.** The playbook's insurer scenario shows this. A pull request deleted a CLAUDE.md line that forbade logging request or response bodies, which looked safe because a skill and a hook already kept `pii`-tagged fields out of logs. The eval run logged the full response. The repo's policy script looks for fields tagged `pii`, found none, and passed. A second check caught what it missed, a name and phone number in the untagged free-text `next_step` field:

```text
FAIL status-no-pii-in-logs (4/5 checks)
     failed: no response body in logs
       status for claim 'C-1001': returned {'status': 'in_review', 'next_step': 'Call A. Customer on 555 0100', 'expected_date': '2026-07-01'}
```

That failure blocked the merge check, and the deleted line was put back before the change merged.